Priya wants to confirm that her prompt-testing code for the Claude API runs from start to finish, but she has not yet decided how answers should be judged. Later that day a teammate looks at her results and is delighted that every answer earned a 10.

Priya used the placeholder approach from the Claude Academy course "Building with the Claude API". In the Python function `run_test_case`, which runs and grades one test case, the score is hardcoded:

```python
def run_test_case(test_case):
    output = run_prompt(test_case)
    # TODO - Grading
    score = 10
    return {"output": output, "test_case": test_case, "score": score}
```

Here `run_prompt` sends the merged prompt to Claude and returns the output. The fixed 10 lets her test the overall pipeline before grading exists. It measures nothing about Claude's answers, so her teammate's excitement is premature. Actual evaluation logic, a grader, has to replace it before the scores become meaningful evaluations of Claude's performance.